**Both plugin lists are empty after a Claude Tag Bundle edit**

Empty `plugin_ids_added` and `plugin_ids_removed` lists don't prove that a Claude Tag Bundle's plugins stayed the same. In an organization that uses a customer-managed encryption key, or that couldn't be checked for one, both can be blank. Entries can also go missing after a cut at 100 plugins or the removal of something that wasn't a valid plugin ID. The Activity Feed event `ccr_agent_proxy_profile_updated` signals each case by setting `plugin_ids_incomplete` to `true`. Only Claude Enterprise organizations get the beta Claude Tag API.